A mobile app agency has finished a client project. Its operations lead, Arjun, wants to take that project's area off a workload sign-in rule that several projects share.

The call for this in the Claude API is Remove Federation Rule Workspace, one of the beta endpoints for federation rules (part of workload identity federation). It uses the `DELETE` method and takes two IDs in the path:

```
DELETE /v1/organizations/federation_rules/{federation_rule_id}/workspaces/{workspace_id}
```

Arjun fills in `{federation_rule_id}` with the rule and `{workspace_id}` with the workspace to remove from it. To check the rule's workspaces first, he can send `GET` to `/v1/organizations/federation_rules/{federation_rule_id}/workspaces`.

Removal requires an OAuth access token with the `org:admin` scope. Running `ant auth login --scope org:admin` provides one, and so does a workload identity federation rule. The endpoint does not accept Admin API keys.